# Questions from a New Claude Tag User

These answers are for someone whose Slack channel already has Claude Tag, the Team and Enterprise feature that lets people mention `@Claude` and get work back in the thread.

**How do I learn what Claude can get to?**
Its reach begins with the channel you are in, and asking is the fastest route. Post `@Claude what can you access from this channel?` there.

**Is there a list I can look at instead?**
Yes, provided you are signed in to your Claude organization. The footer of a Claude reply has a **Configure** link that shows the channel's connections, which are the outside services an admin has connected for it.

**Why don't I see that link?**
Replies in org-shared channels don't include it.

**Can it tell me what our on-call runbook says?**
It can when a docs connection like Google Drive, Notion, or Confluence is in place. Claude answers policy and runbook questions and gives the source with the answer.

**What about last month's signups by region?**
With a data warehouse connection, a question in everyday language becomes a warehouse query and a chart.

**We finally agreed on something in a long thread. Now what?**
Ask Claude to turn the settled discussion into a decision doc, a reply to the customer, or filed tickets. If a sign-off is still pending, it can follow up until the approval lands, and it can post standing status digests for the project.

**Is it useful just for me?**
A channel of your own works for scratch questions, digests of channels you don't read, and reminders of what you promised to do.